**Admin questions about Enterprise-managed auth in Claude**

Enterprise-managed auth is the Team and Enterprise feature that authorizes a connector once for an organization. Its two identity sources are IdP-managed auth (generally available) and Claude-issued auth (beta), in which Claude signs in current members.

*Which connectors can I provision this way?*
Currently Amplitude, Asana, Atlassian, Canva, Crossbeam, Datadog, Figma, Granola, Linear, Lovable, Monday.com, Notion, Slack, Supabase and Unblocked. The list isn't closed, because any MCP provider can add support for Enterprise-managed auth.

*Can I set one team's sign-in method without opening every connector?*
Yes, for a custom role. Open it in Organization settings > Roles and go to its Connectors tab. Under "How members connect", pick Individually to have members sign in with their own accounts, or Managed authorization to send them through the identity source set for each connector. Set per connector lets you decide one connector at a time.

*What happens if I turn Claude-issued auth off?*
Users go back to connecting to the service themselves. The switch is the "Disable" choice in the connector's Managed authorization settings.

*We suspended a departing employee in our directory and use SCIM. Are they out of Claude?*
No. With directory sync (SCIM), Claude removes a member when the directory deletes them. Suspending them or marking them inactive doesn't remove them. Because Claude-issued auth signs for current members, check that the person is gone from your Claude member list.